**We edit our agent often. Can I tell afterward which version a scheduled run used, and what time it was supposed to fire?**

Both are on the deployment run object in Claude Managed Agents (beta). `agent` gives the agent's `id` and `version`, and `trigger_context` gives the trigger type and `scheduled_at` time. Here is a failed run:

```json
{
  "type": "deployment_run",
  "id": "drun_01abc124",
  "deployment_id": "depl_01xyz",
  "trigger_context": { "type": "schedule", "scheduled_at": "2026-05-09T00:00:00Z" },
  "session_id": null,
  "error": {
    "type": "environment_archived_error",
    "message": "environment `env_01abc` is archived"
  },
  "agent": { "type": "agent", "id": "agent_01ghi789", "version": 3 },
  "created_at": "2026-05-09T00:00:01Z"
}
```

The remaining fields are the run's `type` and `id`, the parent `deployment_id`, `created_at`, and the outcome: `session_id` is populated on success, while `error` describes a failure. This run was for version 3 of the agent.